The technical lead at a freight company avoids building on beta features, and his team calls Claude through Amazon Bedrock. In February 2026 he asked whether the option that holds Claude's replies to a defined format had left beta and whether it reached his platform.

Anthropic answered both points in an update dated February 4, 2026. Structured outputs, the feature that Anthropic says makes API responses match a developer's JSON schemas or tool definitions, had become generally available (GA) natively on the Claude Developer Platform and in Amazon Bedrock. The update named three models: Claude Sonnet 4.5, Opus 4.5 and Haiku 4.5. The GA release also added support for more complex schemas. The feature had first appeared as a public beta on November 14, 2025, when it covered Sonnet 4.5 and Opus 4.1.